**Case study: same task, different screens in Claude Desktop**

Omar and Priya work at the same agency and both use Claude Desktop connected to Claude for Government. Each needs a summary of a PDF report, yet their screens don't match.

Omar runs version 4 or later. His home screen offers one message box and asks him to choose nothing. He adds the PDF with the plus button and asks for a summary, since Claude reads attached files such as PDFs and text files.

Priya has an earlier version, which separates Chat, for questions, from Cowork, for work in folders. On her computer the two are tabs at the top of the sidebar beside Code, although other pre-version-4 installations present them as a choice in the message box. She has to pick before typing. Attached files belong in Chat, along with questions and web searches, so she selects Chat and attaches the report.

Later Priya looks for her projects. Because Cowork is a tab in her layout, that tab is where projects are found. A third colleague, Wen, also on an earlier version, finds that Cowork can't be selected at all, which means Wen doesn't have it on that computer.

Version is only one source of such differences. Whether a person has web search, folder access, or Code (for software development) depends on the organization's settings and on that person's computer. Wen's next step is to ask the organization's owner about the missing feature.